**A header that says not to retry**

A retailer's release bot updates an inventory-lookup plugin. It gives up completely whenever a server error carries `x-should-retry: false`, leaving staff unsure whether the release went out.

The bot reads too much into the header. For Claude Platform Plugins API uploads that may have been stored, `x-should-retry: false` is only a warning against repeating the request blindly. The checks for a stored upload remain valid.

After Create a plugin, the bot should still resend the create, because that response is the check. After Create a version, it should still list versions newer than the recorded `latest_version_id`, continue with its own if one exists, and upload again otherwise. A separate rule covers a repeated `registration_pending` error, where `false` on the new upload's response means stop and contact support.